Adaptive thinking became the default on Claude Sonnet 5 (`claude-sonnet-5`) when the model was released on the Claude API on June 30, 2026, so a request did not have to turn it on. The same release removed manual extended thinking, the form that specified a token budget:

```
thinking: {type: "enabled", budget_tokens: N}
```

Claude Sonnet 4.6 had only deprecated this form. Claude Sonnet 5 dropped it completely and answered it with a 400 error.